A chief of staff suspects that dozens of teams are trying AI on their own, yet nobody can tell the board how many projects exist or which ones are mature. Advantage Solutions, a North American retail solutions provider, answered that question with an outside review.

In early 2026 it commissioned an enterprise AI diagnostic with Tenex, an AI transformation firm. The diagnostic surfaced more than 50 active AI use cases at varying levels of maturity. It also made clear that Advantage needed three things: governance, fluency and a clearer set of priorities. Advantage then began deploying Claude Enterprise, and Anthropic's case study reports that the number of AI use cases surfaced organically across the business grew to more than 100, up from 50 at the time of the diagnostic.